`client.files.upload` in the Anthropic Python SDK stores an image in the Claude Files API the same way it stores a PDF. The `file` argument takes a `(filename, content, content_type)` tuple, and for a PNG the content type is `"image/png"`. The returned object's `id` is the file ID that Messages API requests use to refer to the picture. The Files API is out of beta, so `client.files` needs no beta header, but it does need SDK 0.124.0 or later.

```python
import anthropic

client = anthropic.Anthropic()

image_file = client.files.upload(
    file=("photo.png", open("photo.png", "rb"), "image/png"),
)
print(image_file.id)
```